# Troubleshooting: beta Files and Skills code stops compiling on Anthropic Java SDK 2.59.0

**Symptom.** Code that calls `client.beta().files()` or `client.beta().skills()` fails to build after an upgrade to version 2.59.0 (2026-08-27) of the Anthropic Java SDK.

**Cause.** That release moved both beta services to the generally available (GA) shapes. They stopped sending the `files-api-2025-04-14` and `skills-2025-10-02` headers and began returning the same shapes as `client.files()` and `client.skills()`, with `Beta`-prefixed model class names. Raw HTTP requests that still sent those headers kept receiving the beta shapes, so a hand-written request and an SDK call can return different fields.

**`BetaSkill` is missing from the messages package.** The class `com.anthropic.models.beta.messages.BetaSkill`, a container skill reference with `skillId()`, `type()` and `version()`, was renamed `BetaContainerSkill`. The freed name went to `com.anthropic.models.beta.skills.BetaSkill`, the Skill object that `create`, `retrieve` and `list` return in place of `SkillCreateResponse`, `SkillRetrieveResponse` and `SkillListResponse`. Switching the import to the skills package is the wrong fix for a container reference; that code needs `BetaContainerSkill`.

**`displayTitle()` or `latestVersion()` is missing.** Call `displayName()` and `latestVersionId()` on `BetaSkill`. `SkillCreateParams` changed from `displayTitle()` to `displayName()` as well.

**`hasMore()` is missing.** Both `SkillListPageResponse` and `VersionListPageResponse` dropped it. File listing lost `hasMore()`, `firstId()` and `lastId()` on the page and on the response.

**`beforeId()` or `afterId()` is missing.** `FileListParams` began paginating with `page()` and `ids()`. The call `client.beta().files().list()` began returning a `FileListPage` over a `FileListPageResponse` that has `data()` and `nextPage()`.

File listing code built on `autoPager()` needs no pagination edits, because the release left that method unchanged.